**Reading the "block the default model" startup message in Claude Code**

Suppose Claude Code exits at launch and prints a line like this:

```text
Claude Code can't start: your organization's managed settings block the default model (claude-opus-5-5) in "deniedModels", and none of the models they allow can be used as the default instead. Ask your administrator to update "deniedModels" or "availableModels".
```

The session was set to start on the Default model option, and no model was left for it to use: the default model in parentheses is blocked and so is each model it could step down to. The cause is the `deniedModels` list in the organization's administrator-deployed managed settings.